"Where in the tool definition does the key go?" asks a developer wiring a university library's catalogue service into a research-helper agent on Claude Managed Agents. The plan is for the library's own server to perform the lookups.

The key goes nowhere in it. In the host-side secret pattern, the agent template declares only a custom tool's type, name and input schema. In TypeScript:

```ts
tools: [{ type: 'custom', name: 'catalogue_search', input_schema: { /* query */ } }]
```

The credentials live only in the orchestrator, the library's process that reads the session's SSE stream. When the agent emits an allowed `agent.custom_tool_use` event for `catalogue_search`, the orchestrator runs the lookup with its own key and responds with `user.custom_tool_result`, so the container never sees the secret. This pattern is for cases where a vault `environment_variable` credential, the first-class option in cloud environments, doesn't fit.